A help desk technician sees the connection test pass and chat working in the desktop app, so he marks the rollout of the company's startup script as done. The next morning, developers report that their coding replies fail.

In Claude Desktop on 3P, those checks say nothing about a corporate launcher, the organization's program that starts Claude Code. The Claude tab, the connection test and session titles all bypass the launcher and use the credential in Claude Desktop's configuration. A passing connection test therefore doesn't prove that the launcher supplies a credential.

The real check is to start a Code session and send a message. Watching the session open isn't enough, because it starts even with no credential. In that case every reply fails with a message saying that Claude Code has no working credentials.